# Review: onboarding notes for a new Claude API integration

A teammate submitted these setup notes for a new service that calls Claude through the Claude API from two workspaces.

```text
1. Get an Admin API key so the service can call Claude.
2. Set Linked account to "Not linked".
3. Set Scope to "Organization". No other change to requests.
4. Run: export CLAUDE_KEY="sk-ant-..."
```

**Line 1 names the wrong kind of key.** Admin API keys exist to manage an organization. Calling Claude is the job of a Developer API key, which is created in the Claude Console. The notes could also mention that some Claude API authentication methods work without any key, so the team should consider those first.

**Line 2 picks a legacy type.** Linked account determines who the key acts as, and **Not linked** yields a legacy workspace key, which shouldn't be used for new integrations. This service is new, so link the key to a person or to a service account.

**Line 3 is half right.** Scope is the workspace that a key works in, and **Organization** is the correct value for a key that spans several workspaces. Requests do change, though: each one must state its workspace in the `anthropic-workspace-id` header.

**Line 4 uses the wrong variable.** The name that the Claude SDK and the CLI read automatically is `ANTHROPIC_API_KEY`. Replace the line with:

```bash
export ANTHROPIC_API_KEY="sk-ant-..."
```

Note in the instructions that this command covers only the current shell session.